**Four answers and a record in `PLAN.md`**

Four answers are open to the person once a subagent has been turned into a skill and tools in the main agent and the result has been measured. They are offered in a single question: "Keep it and go on to <next item>? keep and go on / keep and stop / fix / revert". When the choice is made, `PLAN.md` gets the item checked off along with the figures and what the person decided. This is how Step 3, the fold step of Anthropic's single-agent-loop-kit, finishes.